**Q: Our debug log captured reasoning summaries on Claude Sonnet 4.5. After moving to Claude Sonnet 5.6 that column is blank, though we never configured display on either. Why?**

The defaults differ. Claude Sonnet 4.5, along with Claude Sonnet 4.6, Sonnet 4 and Haiku 4.5, defaults to `"summarized"` thinking display. On Claude Sonnet 5.6, a `thinking` block comes with a signature and no text unless you set `display`, which hides both the reasoning and the progress updates that the model writes between tool calls.

Code migrating from those four models has to request summaries explicitly. Set `display` to `"summarized"` in the thinking configuration, and Sonnet 5.6 returns summaries of its reasoning together with the progress updates.